Can a Claude Developer API key be given more time after it already exists? It can't, because the duration is locked when the key is made. Work out how long your code will need the secret for its Claude API calls before clicking through the **Create key** dialog in the Claude Console. The field that records the duration there is **Expires**, and it allows no later change.